The stable OpenTelemetry tracing feature of the Claude API and Anthropic SDK works with these models:

- Sonnet: `claude-sonnet-5-6`, `claude-sonnet-5-5`, `claude-sonnet-5`, `claude-sonnet-4-6`
- Haiku: `claude-haiku-5-5`, `claude-haiku-4-5-20251001`
- Opus: `claude-opus-5-6`, `claude-opus-5-5`, `claude-opus-5`, `claude-opus-4-8`, `claude-opus-4-7`, `claude-opus-4-6`, `claude-opus-4-5-20251101`
- Fable: `claude-fable-5-2`, `claude-fable-5-1`, `claude-fable-5`
- Mythos: `claude-mythos-5-2`, `claude-mythos-5-1`, `claude-mythos-5`, `claude-mythos-preview`

Together they make twenty supported model IDs across five model families.